**The /eval-builder report in Claude Code says /code-review missed some of our old bugs. What do I do with that?**

Add a rule to `REVIEW.md` for the bugs that `/code-review` missed, then rerun the eval to see whether the rule helped. The eval is the check that `/eval-builder` performs: it runs `/code-review` on old pull requests that introduced bugs you later fixed, each as it was at merge time, and reports which bugs the review would have caught. The rerun tells you whether the missed bugs are caught once the rule is in place. `/eval-builder` was announced in beta on December 14, 2026, and running evals counts toward your usage.